**When a cloned repository's plugin stays unloaded until the folder is trusted**

You might trust a parent folder, or run Claude Code with `-p`, and still see a repository's plugin fail to load. Neither action is sufficient. Claude Code waits until you accept the workspace trust dialog for the folder itself, which is the same check it applies to project allow rules in `.claude/settings.json`. The reason is provenance: the plugin was committed to the repository and is delivered to anyone who clones it. Plugins of this kind are called project-scope plugins.